Mutually exclusive ceilings are Claude API savings estimates that claim the same tokens; caching an inlined document and deleting that document are an example. A savings ceiling is the most one cost lever could save. The procedure for handling overlap has three steps: compute every ceiling unconditionally, rank them, and then deflate each one by its overlap with the levers ranked above it. After deflation, the shortlist's combined savings can never sum past the bill.